**Worked Example: Recording a Hearing with `/matter-update`**

Suppose in-house counsel using the litigation-legal plugin from anthropics/claude-for-legal wants to record that a hearing was held and a new deadline was set. Counsel types `/matter-update` and names no matter. The steps below follow the skill's instructions to Claude.

The slug, which identifies the matter, is a required input. Because none was given, Claude is to ask for it and present a short list of recently updated matters to choose from. After counsel picks one, Claude confirms that the slug exists in the `matters/` folder and in the log file, `_log.yaml`.

Classification comes next. A hearing held and a deadline set are both Procedural events, alongside motions filed or received and orders issued. Had counsel been reporting depositions, a production or a served subpoena, the type would be Discovery. New facts, a key document or a merits ruling would make it Substantive. Claude also prompts for the date and a summary.

Nine log fields could change in an update:

```
status:
stage:
risk:
materiality:
exposure_range:
next_deadline:
outside_counsel:
internal_owners:
legal_hold:
```

The skill tells Claude to ask only about the fields that the event type is likely to affect. It says procedural updates usually touch just `stage` and `next_deadline`, so those are the natural prompts here. A settlement offer, by contrast, might touch `materiality`, `exposure_range` and `status`.

To finish, Claude appends a dated entry to `matters/[slug]/history.md`, sets `last_updated` in `_log.yaml` to today, applies the field updates that counsel supplied, and confirms.